**Returning 413 on an oversized payload is correct HTTP, not an outage. Inference hooks won't hold that against us, will it?**

It will. Inference hooks (Claude Enterprise) treats an HTTP `413` from your AI security server as a failure. Sustained webhook failures attributable to that server trip the circuit breaker, which stops enforcement and leaves inspected requests to your **Failure handling** choice.

A single breaker covers everything. Failed prompt checks, failed tool call checks, and failed file checks (beta) all count toward it, so a run of `413` responses on files can halt prompt and tool call inspection too. **Shadow mode** is an exception, because no error counts toward the breaker there.